`rm -f slide-*.jpg` is the second of four commands that the pptx skill in Anthropic's anthropics/skills repository uses to turn a presentation into slide images. Its job is to clear stale images left over from prior runs. It comes before `pdftoppm`, the tool that writes the new JPEG files:

```bash
rm -f slide-*.jpg
pdftoppm -jpeg -r 150 output.pdf slide
```